Delete Session, a beta endpoint of the Claude API, can be called with curl against `api.anthropic.com` to permanently delete a Managed Agents session. The command puts the session ID in the URL through `$SESSION_ID`, sets the method with `-X DELETE`, sends the version and beta headers, and passes the API key as a bearer token.

```bash
curl https://api.anthropic.com/v1/sessions/$SESSION_ID \
    -X DELETE \
    -H 'anthropic-version: 2026-10-21' \
    -H 'anthropic-beta: managed-agents-2026-04-01' \
    -H "Authorization: Bearer $ANTHROPIC_API_KEY"
```